Forty lines of a museum audio-guide company's reporting script do nothing except set headers and loop over page tokens. The developer who inherited it wonders how much can be deleted.

Most of it can go. For the Usage and Cost Analytics API (beta), the Anthropic SDK and the `ant` CLI attach the required `anthropic-beta` and `anthropic-version` headers automatically. They also fetch the remaining pages while the results are being read. In Python:

```python
client = anthropic.Anthropic()

rows = client.beta.organization.analytics.usage.list(
    starting_at="2026-09-01T00:00:00Z",
    ending_at="2026-09-08T00:00:00Z",
    time_bucket_width="1d",
    group_by=["model"],
    limit=10,
)

for row in rows:
    print(row.usage.total_tokens)
```

One consequence is easy to miss. Here `limit=10` sets the page size only. It is not a ceiling on the loop, which keeps going through later pages and can print far more than ten rows.